# Two moments when the Console checks a Linked billing app's domains

Domain proof shows that an organization controls a hostname, by way of a DNS TXT record. For Linked billing apps (Claude Platform OAuth, beta), the Claude Console can ask for proof when you publish and when you edit a live app. Organizations with invoiced billing face neither check.

## At publishing

The default expectation is that redirect URIs sit on the homepage's domain or a subdomain of it. Earlier proofs relax this. When domains that the organization has already proven cover the homepage and each redirect URI that isn't local, the **Prove your domain** step never appears, and the URIs may live on other domains.

## At an edit to a live app

The trigger is narrow and the scope is wide. Only a changed homepage or redirect URI prompts a proof, so a rename alone doesn't. Once prompted, the Console examines every domain that the app uses, including unchanged ones, and names those that none of the organization's proven domains cover. A redirect URI can end up away from the homepage's domain as long as the organization proves that domain.

## What the two share

Local redirect URIs, meaning those on `localhost`, `127.0.0.1`, or `[::1]`, are exempt: they needn't be on the homepage's domain, and a live edit doesn't check them. The exemption concerns domains only. Changing a port in `http://localhost:3000/callback` on a live app still starts a review.

Either moment can also stall. Should the dialog box present a message where the record belongs, for example that the organization has reached 20 domain names, you can't move forward until it's resolved, and Anthropic support is the place to get help.